# Walkthrough: from a question to a chart and a mockup in Claude Code

This sequence takes a product question through research, visualization, and a landing page draft in one Claude Code session.

**Set the reasoning level.** The effort level governs how much reasoning the model applies.

```
/effort max
```

`max` lasts only for the session. The other choices are `low` through `xhigh` and `auto`, and `/effort status` prints the level in effect. The command also works in non-interactive `-p` mode on v2.1.205 or later.

**Research the question.**

```
/deep-research how do cities price bike-share memberships?
```

`/deep-research` is a workflow. It fans out web searches, fetches sources and cross-checks them, and synthesizes a cited report. The question is a required argument.

**Chart the findings.**

```
/dataviz compare membership prices across cities
```

With this skill, Claude chooses a chart form for the data, gives colors by role, and runs a bundled script that validates the palette for contrast and colorblind safety. Mark, interaction, and accessibility rules are applied as well. The colors come from a brand-neutral placeholder palette, so substitute your own.

**Draft the page.**

```
/design a landing page for a bike-share membership
```

`/design` places drafts as artboards on one canvas and publishes them as a Claude Design artifact. Besides landing pages, it handles UI mockups, screen flows, and posters. This step needs Claude Code v2.1.265 or later, artifacts available in the session, and the Design template available on the account. Separate requirements apply to Claude Desktop on a third-party provider.